An organization may have `CLAUDE_STREAM_IDLE_TIMEOUT_MS` in Claude Code's managed settings and also configure a stream idle timeout in Claude Desktop on third-party (3P) with an LLM gateway. For sessions launched by the desktop app, the app's own value wins for as long as it is set. The key that takes priority is `inferenceStreamIdleTimeoutSec`, which sets the extra seconds to wait for model output on a stream carrying only keep-alive pings and applies to the gateway provider only.